Per-round diff approval, recorded as `approve_each_round` in a hill-climbing loop's `_state.json`, makes the loop show each round's diff for a yes/no before the round runs. Hill-climbing here is the iterative improvement of a Claude-powered app against a fixed eval. Approval is not the default, but it is the recommended setting when the artifact being edited is customer-facing copy, legal, medical or regulated content, or anything the app owner has said a human must own.